A cloud administrator at an insurance-software firm reaches Claude through AWS. He has an access key, a secret key and a session token, and he wants to check what is stored for one customer.

On Claude Platform on AWS, the Get User Profile endpoint returns a user profile, the record of an entity that a platform serves through the API. The request goes to a regional host and is signed with SigV4 using his AWS credentials:

```bash
curl https://aws-external-anthropic.$AWS_REGION.api.aws/v1/user_profiles/$USER_PROFILE_ID \
    -H 'anthropic-version: 2026-10-21' \
    --aws-sigv4 "aws:amz:$AWS_REGION:aws-external-anthropic" \
    --user "$AWS_ACCESS_KEY_ID:$AWS_SECRET_ACCESS_KEY" \
    -H "x-amz-security-token: $AWS_SESSION_TOKEN" \
    -H "anthropic-workspace-id: $ANTHROPIC_AWS_WORKSPACE_ID"
```

`AWS_REGION` appears twice, once in the host name and once in the signing string. The session token goes in `x-amz-security-token`, the workspace ID in `anthropic-workspace-id`, and `USER_PROFILE_ID` is the profile's `uprof_...` ID.